Exporting a nonprofit's donation data for reporting is possible from Claude through a plugin whose tool list includes `create_export`, `get_export` and `get_export_download_url`. Two upload tools, `create_asset_upload_url` and `finalize_upload`, and two filter tools, `create_filter_view` and `delete_filter_view`, appear on the same list. These seven tools come from Chariot, a plugin in the Claude marketplace for nonprofits and their finance teams.